**Q: On Claude Platform on AWS, how do I keep a 10-hour MCP Task from losing its result? It runs in a subagent, and I planned to ping the session now and then.**

The ping is right, but move the task to the primary thread. On Claude Platform on AWS, a Claude Managed Agents session (beta) requires reauthentication 6 hours after the last user event. If that happens before an MCP Task (a long-running MCP call in a session with async tools) ends, the session goes idle with an error and the script gets no result. Sending a `user.message` before the 6 hours pass avoids this.

That message doesn't reauthenticate a subagent's thread, though, so it won't protect a task running there. Run long MCP Tasks on the primary thread.